**My Zoom API calls are failing, sometimes with a 401 and sometimes with a 429, and my webhooks never show up. Where does the Zoom plugin send me?**

The `build-zoom-rest-api-app` skill in the Zoom plugin (Anthropic's knowledge-work-plugins repository) says to begin with the preflight checks in its 5-Minute Runbook, `RUNBOOK.md`. From there it routes by symptom. A 401 Unauthorized goes to Authentication Flows, where you should check token expiry and scopes. A 429 Too Many Requests goes to Rate Limiting Strategy. Webhooks that are not arriving point to the Webhook Server example. Token or scope failures have their own document, the Token + Scope Playbook.